While browsing traces from Claude for Word in her team's custom OpenTelemetry collector, an observability engineer spots tool spans that point to a parent she cannot find. The user's prompt is nowhere in the trace.

A task pane that closed or reloaded in the middle of a turn explains this. In Claude for M365, the prompt sits on the turn's root span, `agent.query`, which is sent when the turn ends. If the pane closes or reloads first, that span usually still arrives, marked with an error status. Delivery is best effort, though. Some Office apps close the pane without notifying the add-in, and browsers limit requests sent during closing to 64 KB in total.

When `agent.query` does not arrive, the prompt is missing and the turn's other spans name a parent that never arrives. She should expect such gaps in Claude Enterprise and direct-provider deployments alike.